**Why a time value shouldn't be updated in place**

Editing a line near the top of a conversation on every turn changes the prefix that prompt caching compares, so the match is lost. A developer who wants Claude to track how many seconds have gone by, and how that compares with any limit, avoids the problem by leaving prior content untouched and adding the new reading after the most recent user message. That append-only placement is how an elapsed-time clock works alongside caching on the Claude API.